**Finance asked which price list applies when `claude-opus-4-8` finishes a request that `claude-fable-5-2` abandoned halfway. One or both?**

Both, when the decline comes mid-stream. Under the Claude API's beta server-side refusal fallbacks, where a declined request is re-run on a backup model within the same call, that case has two charges. The attempt that Claude Fable 5.2 declined partway through its output is billed at normal rates. The rescue is billed at the fallback model's own rates, which in your setup means those of `claude-opus-4-8`.

Cache repricing for the rescue is applied automatically, so your request needs nothing extra for it. A decline that arrives before any output is a separate case, covered on Anthropic's platform site under "How refusals are billed".